**Q: What does the code in Claude Code's Code Mode actually look like? An example would help.**

Code Mode is the experimental Claude Code feature in which Claude writes JavaScript that makes its tool calls. If you ask Claude to raise a retry limit, it might write this:

```javascript
const files = await $`rg -l "function retryPolicy" src`.text();
const target = files.trim().split("\n")[0];
await edit(target, "maxAttempts: 3", "maxAttempts: 5");
({ edited: target, tests: $`npm test -- retryPolicy`.nothrow() });
```

The first two lines find the file, the third edits it by changing `maxAttempts: 3` to `maxAttempts: 5`, and the fourth runs the tests. That last line also determines what Claude gets back: the file's path and the test output.